A contractor with full shell access to an independent bookstore chain's servers schedules a late-night fix for Claude's stock-lookup tools, expecting to work alone. He should book a second person.

Switching a Claude Enterprise MCP tunnel to a certificate authority (CA) that setup added needs an Owner, meaning an Owner or Primary Owner, who opens the tunnel's page from **Organization settings > Tunnels** in claude.ai. The Owner handles four actions:

1. Finding under **Certificates** that setup added a new CA.
2. Comparing that CA with the fingerprint printed from the install.
3. Revoking the old CA after the tool call test passes.
4. Revoking the install's setup tokens under **Setup tokens**.

The contractor covers the command-line work, such as `openssl verify` with OpenSSL 3 and printing the fingerprint. For a research preview tunnel, the procedure applies only on release 3.0.0 or later.